Priya builds internal tools at a furniture retailer and wants an AI agent inside the apps her colleagues already use. She would prefer not to run the agent herself, and she learns fastest from working code that she can start and inspect.

The Managed Agents quickstarts fit that goal. They live in the `managed-agents/` folder of Anthropic's claude-quickstarts repository on GitHub and are built on Claude Managed Agents, which the README describes as "agents Anthropic runs for you, with server-side sessions, sandboxed tools, and an event stream your app consumes." Each quickstart is a complete, runnable app that pairs Managed Agents with a real product surface. Priya can pick the one closest to her plan, for example `slack/` for threaded replies to `@mentions` in Slack, `linear/` for comments on Linear issues, or `chat-sdk/` for a browser chat.